# Usage analytics on Claude Team and Enterprise plans

Organizations on a Claude Team or Enterprise plan can follow team activity, feature adoption and spend from the admin dashboard, and can export detailed reports for their own analysis. Access depends on plan and role. On Team, Owners and Primary Owners have usage analytics. On Enterprise, Admins have them as well, with one exception: an Enterprise Admin can view all analytics except Spend.

An Owner or Primary Owner gets there by clicking their initials in the lower left corner and selecting Analytics. The settings hold an Overview page, product-specific options for Chat, Claude Code, Claude Design and Cowork, and a Surveys option for asking users directly about their experience.

The Overview opens with a Summary of three figures: weekly active members, PRs (pull requests) created in Code, and sessions in Cowork. Sections titled as questions follow.

"Who's using Claude?" covers active members and assigned seats, groups, and members. A dropdown on the Active members and assigned seats chart filters it by product, and Claude Design is one of the choices.

"How are they using Claude?" reports adoption level, product stickiness, skills and connectors. Skills are shown with cost per use and number of uses. Connectors are shown with their number of users and with counts of read and write actions. The section also includes "How agentic is their work?", which is in beta.

"What are the results?" turns to output: PRs created, designs created, file operations, conversations, MCP (Model Context Protocol) writes and estimated time saved.